**How close is my agent run to its spending cap? I'd rather look than write code.**

Open the run in the Claude Console session viewer, available to Developers and Admins, and look at the Inspector, a resizable side panel with five tabs. The **Session** tab shows spend against the session's budget when one is set on the Claude Managed Agents (beta) session. It also shows cumulative cost over time, along with the session's details and metadata.

The remaining four tabs are **Events**, **Tools**, **Resources**, and **Threads**. One detail to remember when comparing spend with the cap you configured: a Managed Agents budget amount is in cents, so `"500"` is $5.